**`BashCodeExecutionToolResultErrorCode`**

`BashCodeExecutionToolResultErrorCode` is a string type in the Claude Messages API that gives the error code for a bash code execution tool result. It has five possible values, and they are written in lowercase with underscores between words. In the order used by Anthropic's API reference, the values are these:

```
"invalid_tool_input"
"unavailable"
"too_many_requests"
"execution_time_exceeded"
"output_file_too_large"
```